Pasting a JSON description of a new function into a user message was one developer's workaround in a genealogy app, used whenever a researcher connected a regional archive. The developer wants a real, callable tool instead.

On Claude Platform's Messages API, the app can append a `role: "system"` message whose `content` array holds a `tool_addition` block. The block's `tool` has type `tool_definition`, and `definition` is an ordinary `tools` entry. For a custom tool, that means `name`, `description` and `input_schema`.

```json
{
  "role": "system",
  "content": [{
    "type": "tool_addition",
    "tool": {
      "type": "tool_definition",
      "definition": {
        "name": "search_archive",
        "description": "Search parish records by surname.",
        "input_schema": {
          "type": "object",
          "properties": {"surname": {"type": "string"}},
          "required": ["surname"]
        }
      }
    }
  }]
}
```

This by-value form is in beta and needs the `inline-tools-2026-09-15` header on a supported model such as `claude-sonnet-5-6`. The system message can't directly follow a paused turn.